**Purging 200 old test sessions. Anything I'll regret?**

*Our Claude Managed Agents project is full of experiments, and I want to bulk-delete them this afternoon. A few had interesting runs. What should I do first?*

Save two things from the interesting ones. Copy the events you care about to your own logs with the events API, since session history is kept only until the session is deleted. Then download any files those sessions produced, because they are deleted together with the session.

Your bulk script also needs to handle status: a session that is `running` cannot be deleted. If you'd rather keep a run's history on the platform, archive that session, as archiving keeps its history. Managed Agents is in beta.